When a Wix Stores shop fails to convert, its owner needs to know which funnel step is losing sales and whether tracking issues are involved. Given the shop's URL together with aggregate funnel data, one skill in the Claude plugin WiX Stores Sales & CRO - Automations.app locates that step, tells tracking issues apart, and proposes a measured fix. Its name is `wix-stores-conversion-funnel-diagnostics`.